Admin permissions in Claude Enterprise custom roles sit outside the four-level precedence chain that governs feature access. That chain applies to capabilities such as chat, web search, and Claude Code. An admin permission isn't gated by an organization-level toggle or by a member's own settings, so a member whose custom role grants one has that administrative access.